How many content blocks can be marked for caching in a Claude Messages API request that also has a top-level `cache_control` field? Three. A fourth block-level marker would fill the request's capacity, leave the automatically placed breakpoint without room and trigger a 400 error. The limit comes from the 4 available breakpoint slots: automatic caching is compatible with explicit cache breakpoints, but its breakpoint consumes one slot like any other.